**Q: I'm new to Helm. How do I move my self-hosted Claude Managed Agents sandboxes on Kubernetes to a newer release?**

Run `helm upgrade` on the `cma-sandboxes` chart with the newer release's version and the same settings file you installed with. For a release named `cma` in the namespace `cma`:

```sh
helm upgrade cma oci://us-docker.pkg.dev/anthropic-public-registry/sandboxes/charts/cma-sandboxes --version <newer version> --namespace cma -f cma-values.yaml --wait
```

Afterwards, run `preflight` again, built from that newer release's tag.

Check three things first. If the settings file pins image digests or sets `image.tag`, update them, or the old images keep running. On EKS, any release after the first also needs `--set runtimeClass.create=false`. On GKE, plan the move from the `v1alpha1` Agent Sandbox API to `v1beta1` before upgrading.